**A closing date shown in the design commands**

Mei, a product designer, does her mockups at claude.ai/design and works with an engineer who connects that work to Claude Code. While planning the last weeks of the year, the engineer mentions a new message that appeared when he ran one of the design commands, and she wants to know whether it affects her schedule.

It does. Claude Code 2.1.302, dated October 16, 2026, added a notice to two slash commands, `/design-sync` and `/design-login`. The notice said that standalone Claude Design, the product at claude.ai/design, closes by December 14, 2026. Running either command on that version shows it:

```
/design-sync
/design-login
```

The date applies to the standalone Claude Design site, so Mei should not plan on having claude.ai/design available past December 14, 2026.